**`uplifting-biomolecular-modeling`: the accelerated builds**

`github.com/anthropics/uplifting-biomolecular-modeling` is a public release of accelerated builds of biomolecular modeling tools, linked from Anthropic's September 2026 research post. It contains one kit per tool, 36 in all. The release dates from 17 September 2026. The Binder Gauntlet guide in `anthropics/life-sciences` reports that it is published as-is, is not maintained, and had not changed by 27 October 2026.